# How to pull environment edits and usage credit events in one query

The Claude Compliance API returns activities from `GET /v1/compliance/activities`. These steps collect environment edits together with two usage credit events.

**1. Filter by type.** Pass the types in `activity_types[]`, which cannot be combined with `exclude_activity_types[]`.

```
GET /v1/compliance/activities?activity_types[]=environment_updated&activity_types[]=extra_usage_billing_enabled&activity_types[]=extra_usage_credit_granted
```

**2. Page to the end.** Keep requesting until `has_more` is `false`, because a page can hold fewer than `limit` activities while more remain.

**3. Sort the results by activity type.**

- `extra_usage_billing_enabled` means usage credit billing was enabled for an organization.
- `extra_usage_credit_granted` means a promotional usage credit grant was claimed.
- `environment_updated` means an environment was updated.

**4. Read the envelope of each environment edit.** Take `actor` and the tagged `environment_id`, then loop over `updates`, the array of field-level changes. Treat `id`, `created_at`, `organization_id` and `organization_uuid` as optional.

**5. Extract the entries you track.** This Python loop reports visibility and metadata changes:

```python
for u in activity["updates"]:
    if u.get("type") == "visibility":
        print(u.get("previous_scope"), "->", u.get("current_scope"))
    elif u.get("type") == "metadata":
        print(u["previous_num_keys"], "->", u["current_num_keys"], "keys")
```

The scope fields use `.get` because either may be absent or null; when present, the value is `"account"`, `"organization"` or `"unspecified"`. For metadata, the number of keys before and after is all that is recorded, so the loop has no keys or values to print.